Before the 7 a.m. stand-up, a plant manager at an auto parts supplier needs to know which areas missed their targets, how well the equipment ran, and which stoppages cost the most time. A single blended efficiency score hasn't told him enough.

The daily-production-report skill in the Claude for Manufacturing plugin, listed on the claude.com marketplace, produces the morning production report. Its contents include output against plan, broken out by line, cell and product. It reports OEE (overall equipment effectiveness) with availability, performance and quality shown separately, so he sees the three components individually. It also carries the downtime log ranked in more than one way, one ranking being by minutes.

That covers his three questions: output against plan shows the misses, the separated OEE shows how equipment ran, and the ranking by minutes shows the costliest stoppages in time.